While reviewing a teammate's pull request, Oleksandr notices that the code building picture and sound blocks for their MCP server leaves out the file format whenever the extension is missing. The teammate assumed the format label was a nicety.

It is mandatory. In the Model Context Protocol (MCP) schema, version 2026-07-28, `mimeType` is a required field on `ImageContent` and on `AudioContent` alike, alongside `type` and the base64 `data`. Both blocks below include it:

```json
{"type": "image", "data": "<base64>", "mimeType": "image/png"}
{"type": "audio", "data": "<base64>", "mimeType": "audio/wav"}
```

Oleksandr adds a second review comment: different providers may support different image types and different audio types. The code therefore has to always state the MIME type, and the team should not assume one format works with every provider.